**Add user profile, Configure and the exclusive-workspace checkbox**

**Add user profile**, **Configure** and **Use this workspace exclusively for one of your customers** are Claude Console controls that a platform offering Enterprise Frontier Safeguards (EFS) may find missing. Without **Add user profile**, create the user profile with the API. Without **Configure** on the **Programs** page, check your access to EFS. The exclusive-workspace checkbox needs at least one user profile, so create the customer's profile first, and ask your Anthropic account team if the checkbox still doesn't show.